**Claude connectors: encryption, permissions, and data location**

Connectors let Claude access outside apps and services, and all their data transfers are encrypted. A user can sync only content that they have permission to view in the original source. Connected services process data on their own infrastructure and under their own terms, which may be outside the United States. Settings that control where Claude's inference runs, like the US-only inference setting on Enterprise plans, don't change where those third-party services operate.